`/vendor-check` is the command that runs the vendor agreement status skill in Anthropic's Legal Productivity Plugin. It takes the name of the vendor as its argument:

```
/vendor-check [vendor name]
```

A user who runs the command without a name is not left with a guess: the skill instructs Claude to prompt the user to specify which vendor to check.